# Code Review: A Python Helper That Builds Claude Model IDs

A developer submitted this Python helper, which derives a platform's model ID from the Claude API ID:

```python
def model_id(platform, api_id):
    # api_id has no date, so it floats to the newest version
    if platform in ("bedrock", "claude_platform_on_aws"):
        return "global.anthropic." + api_id
    return api_id
```

**Comment 1: Claude Platform on AWS.** This platform does not use Bedrock-style IDs. It takes Claude API model IDs (the dateless form where the Claude API has an alias) and follows Anthropic's first-party model lifecycle.

**Comment 2: Amazon Bedrock.** One prefix does not fit all four latest models, so use a table:

```python
BEDROCK_IDS = {
    "claude-fable-5-2": "global.anthropic.claude-fable-5-2",
    "claude-opus-5-6": "global.anthropic.claude-opus-5-6",
    "claude-sonnet-5-6": "global.anthropic.claude-sonnet-5-6",
    "claude-haiku-5-5": "anthropic.claude-haiku-5-5",
}
```

Each value is the ID on the bedrock-mantle endpoint or, for a model that Bedrock serves only on bedrock-runtime, its inference profile ID. The keys are the Claude API IDs of Claude Fable 5.2, Claude Opus 5.6, Claude Sonnet 5.6 and Claude Haiku 5.5. Both forms of Claude Models on Google Cloud (Google managed and Anthropic managed), Microsoft Foundry and Claude Platform on AWS use those keys unchanged.

**Comment 3: Microsoft Foundry.** A Foundry request sends the deployment name. Deployments default to the Claude API model ID, or the alias where there is one, so the fallback works only while the name matches. Accept the deployment name as a setting. Foundry follows the Claude API lifecycle schedule.

**Comment 4: the code comment is wrong.** Dateless IDs, used from the 4.6 generation on, are pinned snapshots like every Claude model ID, and their alias repeats the ID. Only for earlier models is the alias a pointer, and it resolves to the dated ID.